**I asked Claude to message my other project and got three buttons. What's the difference between Allow once and Always allow?**

In Claude Code Projects (public beta), the first time you message another of your projects, Claude displays the message and asks for confirmation before it goes out. The choices work like this:

- **Allow once** sends only the message shown.
- **Always allow** sends it and also lets the two projects message each other from then on.
- **Deny** keeps the message from being sent.

To undo **Always allow** later, open **Project settings > General** at claude.ai/code or in the desktop app and turn off **Let this project and other projects message each other**. That stops the project's messages and clears its **Always allow** choices for messages.